**The `settings` block of a Claude Tag Slack workspace in Terraform**

The Anthropic Terraform provider, which is in public beta, represents a Slack workspace that an organization has connected as the resource `anthropic_beta_claude_tag_slack_workspace`. The workspace's own configuration goes in `settings`, which has six optional attributes: `enabled`, `environment_id`, `guest_policy`, `instructions`, `model` and `reply_mode`. Four of them are described here.

`environment_id` is a string that names the environment Claude's sessions run in. It accepts two kinds of identifier. One starts with `env_` and refers to an active environment of the organization. The other starts with `ccpool_` and refers to a self-hosted runner pool of the organization, which has to be a pool that every member may use.

`model` is also a string, and it selects the model Claude uses. The value is either the identifier of a model or the name of a model line, and in both cases the organization must be entitled to it for Claude Tag.

`instructions` carries text for Claude. The limit is 8,192 characters, and the count is taken after leading and trailing white space is trimmed.

`guest_policy` is a nested attribute instead of a string. It decides what Claude does in a channel while a Slack guest is in that channel, and its nested attributes are `allow`, `channel_only` and `restrict`.

Null clears each of these four settings, and `instructions` is also cleared by blank text. A cleared setting is inherited, and its old value cannot be restored.